**SHORT and FULL proof tails compared (math-proof plugin, `/math-proof:siege`)**

Once its rounds of sub-agents are over, the siege skill of the math-proof plugin for Claude Code finishes DIR/proof.md (DIR being the run directory) in one of two ways. Both open with a draft and close with finalize. They differ in the three steps between.

| Step | SHORT tail | FULL tail |
|---|---|---|
| Refine | Not run | REFINE_STEPS launches of `math-proof-judge` with the REFINE BRIEF, named refine_2, refine_3, … in order |
| Select | Not run | One `math-proof-judge` with the SELECT BRIEF |
| DIR/r3_q{k}.md files | None written | Up to MAX_COMMIT, from the select judge |
| DIR/r3_verify.md | Built by the orchestrating session in the shell | Exactly one, from the select judge; built in the shell if missing |
| Commit wave | r3_verify.md alone | Every r3_q file plus r3_verify.md |

A wave is a set of query files answered in parallel, one fresh worker per file. The commit wave goes out as a single wave and has no screen step, the screening that marks a round's answers OK or DEGENERATE.

The shell-built version of r3_verify.md is the same in both shapes. Nothing is retyped: a fixed instruction is joined to the file DIR/proof.md. That instruction tells the worker to go through the draft step by step, asking of every inequality, interchange, cited result and "it follows that" whether it actually follows as written. The worker must then list every error or gap in order of severity and say explicitly whether the main claim is proved. In a SHORT tail this construction is the planned route, because no select judge runs. In a FULL tail it is used only when the select judge leaves the file unwritten.